Three blocks are enough to prepare an empty directory for managing Claude Platform resources as code. One tells Terraform which provider to install, one accepts your organization ID as input, and one hands that ID to the provider.

```hcl
terraform {
  required_providers {
    anthropic = {
      source = "anthropics/anthropic"
    }
  }
}

variable "organization_id" {
  type = string
}

provider "anthropic" {
  organization_id = var.organization_id
}
```

Write them into a file named `main.tf` and run `terraform init`. The command pulls the Anthropic Terraform provider, which is in beta, from the Terraform Registry.